A support ticket lands on Hana's desk at a logistics company. It mentions a colleague only by an identifier copied from the company's Anthropic organization, and she needs to look up that single person without going through the whole membership.

Get User, one of the Users endpoints in Anthropic's organization API, retrieves a member of the organization by user ID. The ID goes at the end of the path:

```
GET /v1/organizations/users/{user_id}
```

Hana replaces `{user_id}` with the identifier from the ticket and sends the request. The method matters here, because the same path serves two other operations: `POST` is Update User, which updates the member's organization role, and `DELETE` is Remove User, which removes the member. Since she only wants to retrieve the member, she uses `GET`.